An escape-room chain rotates its seasonal puzzle every month and uploads the hint sheet for a Claude-powered staff helper. The developer wants each sheet to stop being usable once its month is over.

Uploads to the Claude Files API can carry an expiry. In the Anthropic PHP SDK (0.43.0 or later, no beta header), add `expiresInSeconds`; 30 days is 2,592,000 seconds:

```php
use Anthropic\Core\FileParam;

$hints = $client->files->upload(
    file: FileParam::fromResource(fopen('hints.txt', 'r'), contentType: 'text/plain'),
    expiresInSeconds: 2592000,
);
```

The value is a whole number of seconds counted from the upload, from 3,600 (1 hour) up to 7,776,000 (90 days). It can't be changed afterwards, so the length has to be right at upload time. A message referencing the expired sheet fails, but expiry does not guarantee deletion.